The developer of a sports statistics site can create an environment and upload files without trouble, but listing one session's match summaries won't work. He assumed that calling through the SDK's beta namespace took care of every header.

For Claude Managed Agents, filtering the Files API list by `scope_id` (a session's ID) requires the beta header `managed-agents-2026-04-01`. The `client.beta.files` namespace does not add that header by itself, even though the SDK adds it automatically when creating an environment. Pass it explicitly in TypeScript:

```ts
for await (const f of client.beta.files.list({
  scope_id: session.id,
  betas: ["managed-agents-2026-04-01"],
})) {
  console.log(f.filename, f.size_bytes);
}
```

A service that calls the API over raw HTTP sends the same value as a request header alongside the `?scope_id=<session_id>` query parameter:

```
anthropic-beta: managed-agents-2026-04-01
```